"Color Looks Wrong" is a troubleshooting entry in the Send Raw Video example of the Zoom plugin's Windows Video SDK skill (anthropics/knowledge-work-plugins). It covers custom video sent into a session as a virtual camera, which uses the YUV color space rather than RGB. The example names two possible causes, a mismatch between RGB and BGR order or a wrong YUV conversion, and its fix is to verify the color space conversion formula.